# Handover note: the shared Claude client package after the Go SDK v2 move

You are inheriting the package that builds our Claude API clients, now on the Anthropic Go SDK v2 and API version `2026-10-21`. Five things explain how it is written.

The startup check sends a request on purpose. `anthropic.NewClient` has no error to return, so a client given two credentials is built without complaint and then fails on every request. Our C# v13 and Java v3 colleagues hear about it sooner: they get an `ArgumentException` when the second credential is set, or an `IllegalStateException` from `build()` that names the settings.

I removed the line that passed the result of `anthropic.DefaultClientOptions()` into `NewClient`. The constructor already applies those defaults. Passing them turns a credential found in the environment into one that we passed, and beside our own credential option that makes two.

A credential option in code now decides everything, and no credential is read from variables or from a profile on disk. Under v1, `ANTHROPIC_API_KEY` and `ANTHROPIC_AUTH_TOKEN` won over `option.WithConfig`, `option.WithProfile` and `option.WithFederationTokenProvider`.

The environment still matters for `ANTHROPIC_CUSTOM_HEADERS` and `ANTHROPIC_WEBHOOK_SIGNING_KEY`, which apply to every client from `NewClient`. In v1 they were read only if neither the environment nor a profile on disk held a credential.

One client goes through our gateway, so it carries the gateway's token as its credential and the API key as a header:

```go
client := anthropic.NewClient(
	option.WithAuthToken(gatewayToken),
	option.WithHeader("X-Api-Key", apiKey),
)
```

The gateway must drop `Authorization` before it forwards, as the Claude API expects one credential for each request.